**The `input_required` task status in SEP-2322**

`input_required` is a Task status in the Model Context Protocol (MCP) that lets a server say it needs additional information before it can finish processing a task. SEP-2322, the Multi Round-Trip Requests proposal created on 2026-02-03, builds its persistent tool workflow on MCP Tasks and relies on this existing status to mark a task that is waiting for input. The proposal has Final status and is preserved as a historical record of the accepted design. Protocol changes made after finalization do not appear in it, so the current MCP specification and its changelog hold the authoritative requirements.